**Archive Agent (Amazon Bedrock)**

Archive Agent is a beta endpoint of the Claude API for Claude Managed Agents on Amazon Bedrock. Its job is to archive one agent. The method is POST, and the route ends in `/archive` after the agent's ID:

```
POST /anthropic/v1/agents/{agent_id}/archive
```

The `{agent_id}` placeholder is replaced with the unique identifier of the agent being archived. A successful call answers with a `BetaManagedAgentsBedrockAgent` object, which represents a Managed Agents `agent` on Amazon Bedrock.